**Q: Last I heard, User Profiles wasn't generally available yet, so we've been holding off. Is that still the case in the Anthropic TypeScript SDK?**

That information is out of date. Version 0.136.0 of the Anthropic TypeScript SDK, released on 2026-10-20, made User Profiles generally available.

Two later releases built on it. Version 1.1.0 (2026-10-21) added enforcement status, enforcement actions and a filter to user profiles. Version 1.4.0 (2026-11-02) added `user_profile_id` to External Keys and to Workspaces. If you want all of these together, install 1.4.0 or later, and note that the path from 0.136.0 crosses the breaking 1.0.0 release.